**Why a marker in the middle of a tool list leaves tools out**

When a cache marker sits on the third of five tool definitions in a Claude Messages API request, the prefix it defines contains tools one to three, since a marked tool is cached along with everything defined before it. To bring all five into that prefix, move the marker to the end, as on this closing entry:

```json
{
  "name": "get_time",
  "description": "Get the current time in a given time zone",
  "input_schema": {
    "type": "object",
    "properties": { "timezone": { "type": "string" } },
    "required": ["timezone"]
  },
  "cache_control": { "type": "ephemeral" }
}
```

One `cache_control` field on the last tool is enough.